The Anthropic SDK is the intended home for data-plane calls on the Claude API. "Data plane" means sessions and events, the dynamic resources that an application drives while it runs. Application code opens a session per task with `sessions.create()`, reads its events with `events.stream()`, pushes events with `events.send()`, and reacts to tool calls as they appear. These calls recur on every task or every turn. The `ant` CLI reaches the same API, so the choice is a convention about placement, with `ant` suited to relatively static resources such as agents and environments.